A table designed for classic Claude project rows needs changes before it can hold rows from the new projects experience. It needs a nullable status column (`project_status`: `active`, `archived`, or `null` once deleted) and a nullable name, because `project_name` is `null` for private, deleted, and nameless projects. Counts arrive as `distinct_session_count` instead of `distinct_conversation_count`, and IDs carry the `chan_` prefix instead of `claude_proj_`. That is the row shape of `/v1/organizations/analytics/projects` in the Claude Enterprise Analytics API.